Is your Opus, Sonnet or Haiku model covered if you want to resend declined Claude API requests from your own code? Check the ID against this list: `claude-haiku-5-5`, `claude-sonnet-5-5`, `claude-sonnet-5-6`, `claude-opus-5`, `claude-opus-5-5` and `claude-opus-5-6`. These six are the models in those three families supported for retrying a refused request on another model, which means detecting `stop_reason: "refusal"` and sending the request to a second model.